The overnight account-scoring routine is a Claude Cowork workflow featured in Anthropic's webinar "How Anthropic's sales team run their week with Cowork." According to Anthropic, the workflow scored 4,000 accounts so that account executives (AEs) knew where to focus. The routine ships an interactive dashboard, and sales reps prospect from that dashboard.